**Briefing: the working rules that tres-rollup-rules sets for Claude**

The tres-rollup-rules skill in the TRES Finance plugin for Claude Code analyzes an organization's sub-transactions and proposes rollup rules, which consolidate repetitive activity into one entry per day or month. It instructs Claude on how to work at each stage.

**During discovery.** Claude is to keep context small, which means using aggregations and never fetching full result sets. Discovery queries run in parallel where possible. If the user has given guidance on how to cluster transactions, Claude incorporates it when choosing dimensions.

**Before and during presentation.** The validation step at Step 2.5, called the rollup_review gate, always runs before proposals are shown. After analysis Claude produces two things, an HTML report and a proposal table. It explains its reasoning for every proposed rule and follows the report with a brief conversational summary.

**Before creation.** Claude presents the full proposal and calls the create mutation only after the user has explicitly approved it.

**After creation.** New rules begin as PENDING. Activation and deactivation belong to the backend processing pipeline, so Claude cannot control them directly through the API.

**When the user only wants to see current rules.** Claude answers with a numbered markdown table. Each row gives the rule's Name, ID, Status, Interval and Date range, written as "indefinite" where there is none, along with its wallet, asset, direction, fees setting and any optional filter.